**Q: Does the appendix in S&P Global's earnings-preview-beta report really have to open with a note that the analysis came from AI?**

Yes. In the earnings-preview-beta report template, the Appendix is the final section, placed after all figures, and it must begin with this disclaimer:

```html
<div class="ai-disclaimer">Analysis is AI-generated — please confirm all outputs</div>
```

Its table has four columns, Ref # | Fact | Value | Source & Derivation, with one row for each unique claim referenced in the report, numeric or not. Rows fall into six groups: Quarterly Financials, Valuation, Transcript Claims, Estimates & Consensus, News & Analyst Commentary, and Stock Performance. Subheading rows with the `appendix-group` class separate those groups.